The brackets of `Anthropic::EnumOf[:a, :b]` list the values that a field is permitted to hold. This type belongs to the Claude Ruby SDK, where it creates an enum field in a model for structured outputs, which are Claude responses shaped by a JSON schema. It is written where a type such as `String` would otherwise appear in the declaration.

```ruby
class Task < Anthropic::BaseModel
  required :status, Anthropic::EnumOf[:todo, :doing, :done]
end
```